Before planning training sessions, a museum's tech lead wants to know whether curators reach Claude through an installed app, a browser, a terminal, or an editor. Guessing from message length hasn't worked.

The museum already runs an AI security server for Inference hooks, a feature limited to Claude Enterprise organizations, and `source.client` names the kind of app. Its values are `"mobile"` (a phone or tablet app), `"desktop"`, `"web"` (a browser page, including a phone's), `"cli"` (a command-line tool), and `"ide"` (a code editor extension). It is `null` or absent when the app is unknown or none of these. A curator using a phone's browser therefore counts as `"web"`. In prompt frames and tool call frames, the value normally describes the app that sent the user's latest message. In a file frame, it describes the app that uploaded the file.